**Which refresh failures a scheduler can try again later**

A scheduler that keeps Linked billing customer tokens current (Claude Platform OAuth, beta) has to separate failures that keep the refresh token from failures that might have spent it. In Anthropic's Python sample, a first request that never connected surfaces as `httpx2.ConnectError` or `httpx2.ConnectTimeout`, and a refusal that revoked nothing surfaces as `httpx2.HTTPStatusError`. A token that must not go out again produces `RefreshOnHoldError`; retrying on it risks ending the link with that customer. When all goes well, the access token and its expiry come back as a tuple from `refresh_connection()`.

```python
try:
    access_token, expires_at = refresh_connection(connection_id)
except (httpx2.ConnectError, httpx2.ConnectTimeout):
    ...  # the token wasn't sent: send it again later
except httpx2.HTTPStatusError:
    ...  # nothing revoked: wait or fix the cause, then send again
# No retry handler for RefreshOnHoldError
```